More than 5 million customer interactions with AI agents had taken place on one work management platform since its May 2026 launch, as reported by claude.com on August 20, 2026. They happened on monday.com's rebuilt product, which has humans and agents working together on top of the context, workflows, boards, permissions, and governance already built in. The article calls this agent-first rebuild the most significant change in monday.com's history.